After an organization move in a third-party deployment on Claude Desktop v2.31226.0 (2026-10-08), just one kind of carried-over content needed the user's acceptance: a project's instructions, which new tasks did not use until then. Cowork memory and global instructions took effect immediately with no prompt, and any scheduled task, plugin or skill kept its earlier on or off state. Computers that had already moved on an older release could be affected too, the first time they launched this version. This was the behavior of `claudeAiImport.automatic3pImport`.